**Closing the gap left by sessions already in progress**

Required approval isn't fully enforced while earlier sessions remain. An update that gives an agent the `always_ask` permission policy passes over every session that already exists, whether it belongs to that agent or to a coordinator whose list includes it. With Claude Managed Agents on Amazon Bedrock, offered in beta, the way to bring that work under the new policy is to replace the sessions: start a new one for each, and archive the existing session.